**I'm reading the GDI example for Zoom Video SDK raw frames in the Zoom plugin, and the bitmap height has a minus sign in front of it. That's a typo, surely?**

The minus sign is deliberate. In the Windows GDI rendering example from the partner-built Zoom plugin (in Anthropic's knowledge-work-plugins repository), a negative `biHeight` makes the bitmap top-down, as the code comment says. The rest of the `BITMAPINFOHEADER` sets one plane, 24 bits per pixel and `BI_RGB` as the compression value:

```cpp
BITMAPINFO bmi = {};
bmi.bmiHeader.biSize = sizeof(BITMAPINFOHEADER);
bmi.bmiHeader.biWidth = width;
bmi.bmiHeader.biHeight = -height;  // Negative for top-down
bmi.bmiHeader.biPlanes = 1;
bmi.bmiHeader.biBitCount = 24;
bmi.bmiHeader.biCompression = BI_RGB;
```

This header describes the RGB buffer converted from the SDK's YUV420 frames.